A larger platform might add a product's functionality as a feature. A startup attacking a niche might grow into that product's core market, and a company with similar technology, customer base or distribution might expand into its space. None of them competes today, yet each could. The competitive-brief skill in the product-management plugin from anthropics/knowledge-work-plugins classifies all three as adjacent competitors.